Ingrid's agency blocks every Windows program that is not explicitly approved. Her draft rule for Claude Desktop points to the folder where she found the app and pins the exact version she tested, as she has done for other software.

For a Claude for Government fleet, she should rewrite that rule. When application control is enforced with AppLocker or App Control for Business (formerly Windows Defender Application Control), Claude Desktop should be allowed by publisher or by package family name, not by path. The publisher display name is Anthropic, PBC, and the package family name is `Claude_pzs8sxrjxfjjc`. The rule should also match any version, so that it still applies as the app updates. The agent helper `claude.exe` is a separate executable, and executable or path-based rules need to allow it by publisher too.